`header_count` is an optional number on the `mcp_server_created` activity in the Claude Compliance API feed, available through GET `/v1/compliance/activities`. The activity marks an MCP server being added to the organization, and `header_count` gives how many request headers the request declared. The field is present when the request declared an auth method or declared no auth. In any other case it is absent.